Before switching an Enterprise organization from one Claude Code configuration to separate server-managed settings for each group, an Owner can preview the result for a particular member. Setup of these group-based configurations begins in Claude Code managed settings, and the preview of what the member would get comes from the tool called Check effective settings.